**Five Admin API lookups to rewrite when upgrading the Claude API version**

Code that parses Admin API responses needs new keys once it runs on `2026-10-21`, since old names are absent. A group's roles, once `roles`, come from `role_ids`. A member's group, once `group_id`, is `rbac_group_id`. An RBAC role's `name` became `display_name`. On organization and workspace rate limits, the flat `group_type` gave way to the nested `group.type`. For API keys, what `workspace_id` reported is now expressed, with different values, through `scope`.